Free and paid plans are both supported for people who want their meeting notes, transcripts, summaries and action items in Claude through this AI meeting notetaker, though an account with the service is needed either way. The Claude marketplace listing for Read AI puts it this way: "Requires a Read AI account; works with free and paid plans."